**Waiting for an old explanation to age out**

A maker of backyard weather-station kits left a sloppy explanation on a security sign-off in claude.ai. Its developer plans to do nothing, reasoning that the entry has a finish date and that the company's chats are cleaned up on a schedule anyway.

Waiting will not remove it. The entry is an attestation on the Security posture page, which records how the organization stands on a security control. It consists of fields, including any end date, and a comment, the written answer saved with it. Anthropic keeps both parts after the attestation reaches its end date, after it ends automatically, and after the organization's custom conversation retention period passes.

Storage lasts until someone clears the attestation or Anthropic deletes it along with the organization. The developer should clear it, knowing that an error during clearing might leave the comment stored.